When was each version of an agent last updated? For Claude Managed Agents, a Go program answers by listing the versions with `client.Beta.Agents.Versions.ListAutoPaging` (Anthropic Go SDK, beta namespace) and printing two values from every item the iterator produces. One is an integer that identifies the version, and the other is a timestamp formatted with `time.RFC3339`. The fields holding them are named `Version` and `UpdatedAt`. With `iter` as the returned iterator, the loop reads:

```go
for iter.Next() {
    version := iter.Current()
    fmt.Printf("Version %d: %s\n", version.Version, version.UpdatedAt.Format(time.RFC3339))
}
```

A check of `iter.Err()` follows the loop.